**I want to send a 350-page PDF to Claude in one API request. Does it matter which model I choose?**

It does, because the page limit follows the model's context window size. Most Claude models have a 1M-token window, the largest available, and some have 200k tokens. A single Claude API request can include up to 600 images or PDF pages, but a model with a 200k-token context window accepts only 100. Your 350 pages are within the 600 limit on a 1M-token model and exceed the limit on a 200k model. Large documents can also reach the request size limits before the token limit, so staying under the page count isn't the only check.